**A Claude Code plugin for competition math**

For solving competition math problems in Claude Code, with proofs tested by adversarial verification (checking that looks for flaws rather than for agreement), Anthropic's `claude-plugins-official` marketplace has a dedicated plugin. It is called math-olympiad. Anyone looking for it on GitHub will find it in the repository anthropics/claude-plugins-official, under the path `plugins/math-olympiad`.